An engineering manager wonders whether an automated review would look only at style, or whether it would also consider bugs, security and speed. She opens the `review-pr-ci` command in Anthropic's claude-cookbooks repository to see who does the analysis and what it covers.

In its second step, the command tells Claude to hand the work to a separate agent. Claude is to use the Task tool with this setting and pass along the diff and changed files:

```
subagent_type: "code-reviewer"
```

According to the command, the code-reviewer agent performs a thorough review and analyzes five areas:

- Code quality and best practices
- Potential bugs or issues
- Security concerns
- Performance considerations
- Documentation and comments

The scope is therefore wider than style. The findings matter for what follows, since the command's third step uses them to choose between approving, requesting changes and commenting.